A QA engineer testing a procurement assistant wants a fixture for a fully approved customer, so the onboarding screen can be tested without waiting for a real approval. She needs the true shape of the data.

On Claude Platform, a platform offering Enterprise Frontier Safeguards (EFS) reads a customer's status from `programs.efs` after retrieving the user profile with `GET /v1/user_profiles/{id}`. For an approved profile, the object looks like this:

```json
{
  "status": "active",
  "features": {
    "data_retention_exemption": { "status": "active" },
    "cmek": { "status": "active" },
    "storage": { "status": "active" },
    "human_review_exemption": { "status": "active" }
  }
}
```

The top-level `status` is the overall approval. Each feature is a nested object with its own `status`, rather than a boolean. For other cases, she can set the top-level value to `pending` or `rejected`, or a feature to `inactive`.